**Getting a paused agent running again on a self-hosted Managed Agents server**

A user who finds an agent paused on a self-hosted Claude Managed Agents server may be unable to restart it personally. Pauses applied by an administrator, and pauses applied by the risk detection feature, can be undone by administrators alone, so the step to take is asking one of them to click **Resume**. If that option is missing from the agent's page, check whether the server has risk detection turned off, using the same causes that keep the feature from appearing in the console.